**Troubleshooting: rounds of a hillclimb show no trustworthy movement**

This entry covers hill-climbing a Claude-powered app, the loop of changing the app and re-running a fixed eval. A *rep* is one repeated run of the eval. Four causes can explain a score that refuses to move, or moves without meaning.

*Symptom: changing model, effort or prompt has no effect, and the flow spawns subagents.* Confirm that the parameter reaches every subagent, and that traces record the subagents' turns. When a knob silently fails to propagate, each round spent on it is a no-op.

*Symptom: edits to a mechanism never register in the score.* Turn the mechanism off and run the eval again. A score that barely drops means the eval is not measuring what you are tuning, and further tuning will not show up in it.

*Symptom: the baseline's per-rep scores swing widely.* Any apparent win cannot be told apart from variance. Raise the rep count or move to a calmer slice of cases instead of chasing noise.

*Symptom: you need to know whether a gain exceeds noise, and your prompt generates the artifact being scored.* If each variant builds its memory store, retrieval index or corpus once and all reps read that build, the confidence intervals cover only rescoring noise. The build's own variance is sampled once per variant and no gate detects it. More reps over that single build will not reveal it. When the spread between builds is larger than a plausible one-edit effect, build K times per variant and compare means pooled across builds, or move the lever closer to the score.